In an interactive Claude Code session, `/context` shows what fills the context window. A TypeScript Agent SDK application can get that data programmatically, split by category, skill and tool, by leaving `detail` at its default. Producing it involves token-counting API requests, and these are not visible in the message stream. Setting `detail` explicitly needs Agent SDK v0.3.257 or later. The method is `Query.getContextUsage()`, and it resolves with an `SDKControlGetContextUsageResponse`.

```typescript
// q is the Query object returned by query()
const usage = await q.getContextUsage();
console.log(usage);
```